**Cleaning up files too early**

A cleanup job that removes a file right after the first turn takes away something the server-held conversation still points to. The Claude API keeps files there by reference only, so every file in use must stay available until the client is done continuing. What the server does keep is the conversation sent to the model, the create request's `system` and `tools`, and a fingerprint of the fixed fields for checking subsequent requests. Together these make up a message thread, a beta Messages API feature.